Before writing any configuration, a newly hired DevOps lead wants to see what Claude Code already assumes about his company when it runs without routine permission prompts. He has been guessing from the actions that get blocked.

One command shows him the starting point for auto mode, where a classifier reviews Claude's tool calls:

```bash
claude auto-mode defaults
```

It prints three kinds of environment entry. Context slots describe the organization, its stack, and its security posture, so that the classifier reads the other rules in that context. Trust slots name what the classifier treats as inside the boundary, such as source control and cloud buckets. Sensitivity slots name what the protective rules treat as high-risk, such as production hosts. With the three groups in view, he can decide which entries to add to `autoMode.environment` in his settings.